Rakuten's Code with Claude session on "AI-nization," the company's drive to apply AI across its business, lists among its topics a claim about where the upper limit lies. In the words of the session description, the session explains "why the ceiling is set by how work is structured rather than by model intelligence." This is Rakuten's own view, presented alongside the wins and challenges the company reports from its AI-nization effort.